`/ultrareview`, a review command in Claude Code, changed in several ways in version 2.1.277. In non-interactive sessions it now refuses when the repository has no base branch or shared history. When there is nothing to review, its messages say which case the user is in and offer a command that reviews the latest commit. A new repository's first commit is reviewed in full.